**A session store for development and testing (Claude Agent SDK)**

Developers who want to try storing and resuming Claude Agent SDK sessions during development, or in tests, do not have to write an adapter first. The SDK includes a store for that purpose, named `InMemorySessionStore`. In Python it comes from the `claude_agent_sdk` package and is built with `InMemorySessionStore()`. In TypeScript it is exported by `@anthropic-ai/claude-agent-sdk` and built with `new InMemorySessionStore()`. The resulting object is handed to a query as its session store, the place where transcript entries are mirrored:

```python
from claude_agent_sdk import ClaudeAgentOptions, InMemorySessionStore

store = InMemorySessionStore()
options = ClaudeAgentOptions(session_store=store)
```